**Quick reference: old name to new name when switching Google Cloud offerings for Claude**

Use this sheet when code moves from Claude Models on Google Cloud (Anthropic managed) to Claude Models on Google Cloud (Google managed). Install the SDK package that provides the Google-managed client first, such as `pip install -U "anthropic[vertex]"` for Python or `npm install @anthropic-ai/vertex-sdk` for TypeScript.

| Language | Anthropic managed | Google managed |
| --- | --- | --- |
| Python, TypeScript | `AnthropicGoogleCloud` | `AnthropicVertex` |
| C# | `AnthropicGoogleCloudClient` | `AnthropicVertexClient` |
| Go | `googlecloud.NewClient()` | `vertex.WithGoogleAuth()` |
| Java | `GoogleCloudBackend` | `VertexBackend` |
| PHP | `Anthropic\GoogleCloud\Client` | `Anthropic\Vertex\Client` |
| Ruby | `Anthropic::GoogleCloudClient` | `Anthropic::VertexClient` |
| Rust | `google_cloud::Client` | `vertex::Client` |

Requests sent with cURL have no client to rename. They need a new URL, new headers, and a new body.

In Python, the constructor gains two arguments, a project ID and a region:

```python
# Anthropic managed
from anthropic import AnthropicGoogleCloud

client = AnthropicGoogleCloud()
```

```python
# Google managed, global endpoint
from anthropic import AnthropicVertex

client = AnthropicVertex(project_id="MY_PROJECT_ID", region="global")
```

Substitute your own project ID for `MY_PROJECT_ID`. The Messages API calls made through the new client keep their existing form, with two exceptions: features that the Google-managed offering doesn't support, and some model IDs.

The ID rule applies only to models earlier than Claude 4.6. Swap the hyphen that precedes the snapshot date for `@`:

| Model | Before | After |
| --- | --- | --- |
| Claude Haiku 4.5 | `claude-haiku-4-5-20251001` | `claude-haiku-4-5@20251001` |